At a nonprofit, the office manager who administers Slack is trying to link the workspace to the organization's Claude account. He sends `@Claude connect`, and Claude answers that the "…installation is out of date" without giving him anything to paste.

He is at the pairing step of Claude Tag setup, where `@Claude connect` normally returns a pairing code. This reply means Claude needs a Slack permission that wasn't part of the app when the workspace approved it, and it can't issue a code until the updated permissions are approved.

A Slack admin either approves the update or reinstalls the app. To reinstall, he clicks the **reinstalls the Claude app** link in the reply, or opens Claude for Slack at https://claude.com/claude-for-slack and clicks **Add to Slack**. He shouldn't uninstall first, because installing over the existing app carries settings over. Afterward he sends `@Claude connect` again.